A new hire authorizes dozens of services by hand, and when someone leaves, access has to be revoked on each service separately. Meanwhile the security team has no way to enforce consistent access policies, and ordinary employees are expected to know how authorization works on every server in use. All four enterprise difficulties come from the standard authorization model of the Model Context Protocol (MCP), where each user independently authorizes access to each MCP server. MCP's answer to them is the Enterprise-Managed Authorization extension.